**curl example for Update Organization Webhook Endpoint**

Update Organization Webhook Endpoint, a beta Claude API operation, is called from curl like this:

```bash
curl https://api.anthropic.com/v1/organizations/webhooks/$WEBHOOK_ENDPOINT_ID \
    -H 'Content-Type: application/json' \
    -H 'anthropic-version: 2026-10-21' \
    -H 'anthropic-beta: webhooks-2026-10-07' \
    -H "Authorization: Bearer $ANTHROPIC_API_KEY" \
    -d '{}'
```

The fields to change go in the JSON passed to `-d`, and only those fields are modified. Without the `anthropic-beta` line the response is `404`. The same status is returned until Anthropic turns the feature on for the organization, and organizations with HIPAA readiness enabled have no access.